No pages and no search results come back from web fetch and web search when a Claude Managed Agents environment has limited networking without `allowed_hosts`, because the network restriction applies to those tools too. An agent meant for such an environment can have them turned off. In the beta Anthropic Terraform provider, set `enabled = false` for each one in the `tools` argument of `anthropic_beta_agent`:

```hcl
tools = [{
  agent_toolset_20260401 = {
    configs = [
      { web_search = { enabled = false } },
      { web_fetch = { enabled = false } },
    ]
  }
}]
```